Prompt caching pays off most on four kinds of Claude API workload. The first is prompts with many examples, and the second is large amounts of context or background information. Repetitive tasks with consistent instructions are the third, and long multi-turn conversations are the fourth. In all four, the feature lets the API resume from a cached prefix of the prompt, which cuts both cost and latency.